An engineer wiring a school timetable assistant to Claude Models on Google Cloud (Anthropic managed) has asked an administrator for broader and broader roles, and one call still fails with a 403 that reads `Permission 'UNKNOWN' denied`.

On this platform, Google Cloud checks each request before forwarding it to Anthropic, so a 403 is diagnosed on the Google Cloud side. There are three checks:

1. Confirm that `claude.googleapis.com` is enabled on the project.
2. Confirm that the caller's IAM role, the Google Cloud role that grants its permissions, allows the request.
3. If the error says `Permission 'UNKNOWN' denied`, inspect the request's path.

The third check is the engineer's case. That wording means Google Cloud doesn't offer the route being called, so no IAM role will fix it. The role requests can stop, and the path in the request is what needs review.